**Q: I already trusted my workspace in Claude Code. I pulled in a second folder from outside the repo with `--add-dir`, and it has its own subagents. Trust carries over, right?**

It doesn't. A folder added with `--add-dir` from outside your trusted workspace's repository has to be trusted separately. The frontmatter hooks of subagents in that folder's `.claude/agents/` directory don't inherit the workspace's trust grant.

Frontmatter hooks are the ones written in a subagent's own markdown file, and for project-level subagents they depend on the workspace trust dialog being accepted for the folder containing the agent file. Until the added folder is trusted, its subagents still run, but Claude Code skips their frontmatter hooks and logs an error to the debug log explaining how to trust the folder.